**Requirements to join the MCP Governance WG as a member?**

There are four, following the standard working group model in the Model Context Protocol (MCP) Working and Interest Groups documentation:

1. Sustained participation over 3 months.
2. Meaningful contributions, which for the Governance Working Group means drafting governance docs, reviewing, or facilitating discussion.
3. A nomination from an existing WG Member or Lead.
4. No objections within 7 days from Leads, Core Maintainers or Lead Maintainers.

Attending is therefore not enough by itself. You need a record of contribution and a current Member or Lead willing to nominate you.